# Code review: two parallel follow-ups to one Claude Code session

**Submitted script**

```bash
claude -p --resume <session-id> --output-format json "summarize what we changed" | jq -r '.result' &
claude -p --resume <session-id> --output-format json "list the open questions" | jq -r '.result' &
wait
```

**What is right.** Passing a session ID to `claude -p --resume` is how a script asks an existing Claude Code session a follow-up question and captures the structured response. The `-p` flag makes the run non-interactive. With `--output-format json` (or `stream-json`), a run returns its result, session ID, usage, and cost as structured JSON, and `jq -r '.result'` pulls out the answer.

**What needs to change.** Both commands resume the same session at the same time, so both write to one transcript, the file where Claude Code saves the conversation. Anyone who resumes that session later may find that messages from one of the two runs are missing. The same thing happens when one session is resumed in two terminals at once.

**Requested fix.** Add `--fork-session` to each `claude` command so that both conversations are kept:

```bash
claude -p --resume <session-id> --fork-session --output-format json "summarize what we changed" | jq -r '.result' &
claude -p --resume <session-id> --fork-session --output-format json "list the open questions" | jq -r '.result' &
wait
```

The flag is the command-line way to branch a session, and it combines with either `--resume` or `--continue`, as in `claude --continue --fork-session`. Each fork is a copy of the conversation with its own session ID, and the original is left intact.